**"Screenshot taken" is not a usable answer**

A short text acknowledgment suits a click, but it gives Claude nothing to look at when a view of the page was requested. In the browser use tool (`browser_toolset_20260801`), that request is met with pixels: your application captures the viewport as a PNG and puts it in the result's content list as `{"type": "image", "source": {"type": "base64", "media_type": "image/png", "data": ...}}`, with the encoded image in `data`. The member that expects this image block is `screenshot`.